"Prompt engineering techniques" is the third module of the Claude Academy course "Claude on Google Cloud", which teaches Claude through Google Cloud's Vertex AI. It opens with a lesson called Prompt engineering and then takes up four techniques: Being clear and direct, Being specific, Structure with XML tags, and Providing examples. The "Quiz on prompt engineering techniques" comes at the end.